The page titled "Model IDs and versioning", reachable at https://platform.claude.com/docs/en/about-claude/models/model-ids-and-versions, is Claude Platform's explanation of how model IDs, aliases, and pinned snapshots work. A model ID is the string that identifies a model on a given platform, and it can vary by platform. Claude Sonnet 5, for example, is `claude-sonnet-5` on the Claude API and Microsoft Foundry, `anthropic.claude-sonnet-5` on Amazon Bedrock, and `global.anthropic.claude-sonnet-5` on Amazon Bedrock (bedrock-runtime).